Lena manages a restaurant and wants Claude to turn her scribbled weekly stock counts into supplier orders. She has sketched an ambitious design with several programs and intends to build it all over a weekend before trying any of it.

A custom Claude skill, a folder with a skill.md instruction file, suits the task, but it is better built in steps. She starts with basic instructions in Markdown before adding complex scripts, since the skill can always be expanded later. In skill.md she includes an example input (one week's counts) and an example output (the finished order), which helps Claude understand what success looks like. She tests after each significant change rather than building the complex version all at once.

Skills require code execution to be enabled and are available on Free, Pro, Max, Ultra, Team and Enterprise plans.